**`cache_control` breakpoints are permanent within a thread**

A `cache_control` breakpoint, once sent in a message thread (Claude API beta), stays where it was put. Moving or deleting it would mean sending the earlier message again, and a continue request can't do that. A replay, which resends the full conversation in a new create request, is where hand-placed message breakpoints need attention. Remove them from the earlier messages and keep one on the last block, so that the request remains within the limit of 4 breakpoints for requests with `thread`.